Claude Design gives three ways to refine a design once it is on the canvas. The user can change it by hand, leave a comment for Claude on an element, or ask for the change in the conversation. Every change is saved as it is made, which is why the interface has no Save button.